Changing Conviso Platform data from an MCP (Model Context Protocol) client can go by either of two routes. For the most common writes there are curated shortcuts. Beside them sits a general route, a generic allowlisted mutation engine built around list, describe and execute operations, with "mutation" meaning a change to data. Both routes belong to the write side of the Conviso MCP Server, a plugin in the Claude marketplace.